**Q: What's inside `current_value` for `claude_desktop_allowed_folders_changed`, and why is one count null?**

In this Compliance API update from `GET /v1/compliance/activities`, `current_value` is always set. It describes two Claude Desktop folder lists for "Allow only the folders on the list": one for Mac and Linux, and a separate one for Windows.

```json
{
  "mac_and_linux_all_folders": true,
  "mac_and_linux_folder_count": null,
  "windows_all_folders": false,
  "windows_folder_count": 0
}
```

Each `_all_folders` field is always set. True means "All folders" is chosen, so that list limits nothing, and false means the list applies. A count is null or absent exactly when its matching `_all_folders` field is true. A count of 0 means "No folders" is chosen. The example has "All folders" for Mac and Linux and "No folders" for Windows.